**Q: Am I right that the supplier RFQ skill in Claude for Manufacturing reuses what we entered during onboarding? And where does it get the bids and the status of a sourcing event?**

You are right. The `supplier-quote-request` skill takes standard quality clauses and terms from the `## Plant context` section captured during the `onboarding` skill, and approved suppliers by commodity from its `### Approved suppliers` subsection. The state of a sourcing event comes from the `## Sourcing events` block on the Open work page, or from a table that the buyer pastes. Returned bids can arrive as supplier emails (through Microsoft 365, read-only), PDFs, spreadsheets or pasted text.